Finding `null` where a URL should be is expected in configuration generated while importing agents or vault credentials with the Anthropic Terraform provider. The generated file omits URL values because they are sensitive, and you add them by hand. For an agent, the URLs go in `mcp_servers`. For a vault credential, the arguments to complete are `mcp_server_url` and `token_endpoint`.